**Custom tools**

Custom tools are a Claude Platform feature for connecting Claude to a developer's own code. The work is split between two parties. Claude's part is to ask for a tool to be called. The developer's code then runs the tool and returns the result, so execution of a custom tool happens on the developer's side.